**Q: We run a high-volume product on the Claude API. If a Linked billing charge to a customer can't go through, does the cost silently fall back to us?**

It never does. In the Linked billing beta, a request whose `billing_policy` is `{"type": "billing_policy", "bill_to": "user_profile"}` has two possible outcomes: the Claude API charges the customer's organization, or it refuses the request. You, the operator, are not billed in the customer's place.

For a refusal on `/v1/messages`, read the code from `error.details.error_code`. Values you may see include `user_profile_billing_not_authorized`, `user_profile_not_billable`, and `linked_organization_spend_limit_reached`. These requests also need the `user-profiles-billing-2026-10-01` beta header.